**Our agent clones a private Git repo into `/workspace`. On a Docker Compose install of self-hosted Claude Managed Agents, who can see that code, and for how long?**

Anyone in the Docker host's `docker` group can read it. That access covers each session's `/workspace` files, and clones of private repositories are included, so the group's membership is worth checking before sessions start cloning.

As for duration, the files live in a volume on the Docker host and stay there until the stack removes that volume. Stopping the stack doesn't clean anything up, because a stopped stack removes no volumes. The clone therefore remains readable by that group while the stack is down.